# The dates and durations attached to Claude Opus 5.6

Four points or spans of time describe Claude Opus 5.6 (`claude-opus-5-6`), and each answers a different question.

**October 2026: what it knows.** This month is both the training data cutoff and the reliable knowledge cutoff, the date up to which the model's knowledge is broadest and most dependable. Claude Sonnet 5.6 shares the same reliable cutoff. Claude Fable 5.2 and Claude Haiku 5.5 stop four months earlier, at June 2026.

**December 21, 2026: when it arrived.** The model was released on this day as the latest model, with the status Active.

**December 21, 2027: the earliest it can go away.** Retirement will come no sooner than this date, a year after release. The date is a lower bound and not a scheduled shutdown.

**30 days: data retention.** Using the model requires 30-day data retention unless the organization is eligible to use it with zero data retention. The Claude API answers a request that doesn't satisfy this with a 400 error. Organizations on zero data retention or on a cloud platform should consult the model-specific data retention requirements before they build.

Once those dates suit the plan, the `/claude-api` command lets Claude help with the work. For a new project:

```text
/claude-api build a small app that uses claude-opus-5-6
```

For an existing one, this reports the breakage and leaves the code alone:

```text
/claude-api list what breaks moving to claude-opus-5-6. Don’t edit code.
```

The same command can also migrate the project or update its prompts for the model.